The owner of a small yoga studio streams group classes through an app built on Zoom Video SDK. She assumed that a half-hour class would count as half an hour of usage, and she wonders whether class size changes that.

It does. According to the minutes-calculation guide in the Zoom plugin for Claude (`anthropics/knowledge-work-plugins`), Video SDK is billed in participant-minutes. That unit is the sum of each participant's session duration, so every person in the session adds their own time to the total.

The guide's example is a 30-minute Video SDK session with 4 participants, which equals 120 participant-minutes: four people at 30 minutes each. Because the calculation adds up individual durations, someone who joins late or leaves early contributes only the time they were in the session. To project usage, she needs both attendance and how long each person stays.